**Index and news tools in the CoinDesk Data & Indices Connector**

The CoinDesk Data & Indices Connector for Claude, which supplies digital asset market data, has two tools for indices and one for news. The index pair is `fetch_index_tick` and `fetch_index_ohlcv`, and the news tool is `fetch_news`, the final entry in the tool list on the Claude marketplace. These are the connector's two smallest groups of tools.

```
fetch_index_tick
fetch_index_ohlcv
fetch_news
```